The model in Rosa's Claude Code setup is called `team-default`, a name that her infrastructure group created on the company's cloud provider. She wants Claude to script its tool calls for a large cleanup, but that name tells her nothing about which model she is using.

The model matters for Code Mode, the experimental Claude Code feature in which Claude writes JavaScript that makes several tool calls in one step. Code Mode requires Claude Opus 5.5, Sonnet 5.5, Haiku 5.5, Fable 5.2, or a later model. When a model is selected by a deployment name or an application inference profile, that name has to point to one of these models. Rosa asks the infrastructure group, which manages the name, what `team-default` points to. Since she connects through a cloud provider, she also needs Claude Code v2.1.331 or later.